# Worked Example: From a Zoom Whiteboard Link to a `get_a_whiteboard` Result

Suppose a developer has a link to a Zoom whiteboard and wants to read that board through Zoom Whiteboard MCP, Zoom's Model Context Protocol (MCP) server for whiteboards. The steps below follow the Whiteboard MCP reference of the Zoom plugin, a partner-built Claude plugin in the anthropics/knowledge-work-plugins repository.

**Step 1: Get a suitable token.** The developer authenticates with user OAuth, which the reference records as the verified working path, given Whiteboard scopes, for both `get_a_whiteboard` and `list_whiteboards`. The required scope set for that token includes:

```text
whiteboard:read:list_whiteboards
whiteboard:read:whiteboard
```

**Step 2: Extract the identifier.** The link looks like this:

```text
https://us05whiteboard.zoom.us/wb/db/6iktP8hJT3e5qaCuwFuAGg/p/180968285929472
```

Two parts of it resemble identifiers. The one that MCP uses as `whiteboard_id` is the segment directly after `/wb/db/`, which here is `6iktP8hJT3e5qaCuwFuAGg`. The number after `/p/`, `180968285929472`, is not the Whiteboard MCP identifier, so the developer sets it aside.

**Step 3: Read the response as it arrives.** A tool named `get_a_whiteboard` suggests one object in return. The reference reports something different: the tool returned a list-style payload that contained the matched whiteboard, not an obviously single-object payload. Following the reference's advice, the developer looks at what the live server sends back and writes the parsing code against that shape, without assuming from the tool's name that the response is a unique object.